**Don't save the error code for next month**

A product manager hit a sign-in error while connecting her team's MCP server on claude.ai. She pasted the code from the error message into a backlog ticket and scheduled the bug report for a sprint several weeks away.

Waiting works against her. The code, which starts with `ofid_`, is the reference ID that claude.ai shows when a connector's connection or sign-in fails. It lets Anthropic trace the exact failure on its side, but it is time-limited, so the failure should be reported soon after it happens.

The better move is to have the server's developer run the diagnostic checklist now and, if no cause appears, report promptly on the `anthropics/claude-ai-mcp` GitHub issue tracker with the ID, the server URL and the server-side logs. If the report does slip, reproducing the failure provides an `ofid_` value to copy again.